**My Claude agent handles one tool call and then quits, even when the task needs several steps. What should a hand-written loop look like in the Python SDK?**

Drive the loop from `stop_reason`. As long as it equals `"tool_use"`, Claude is requesting tools, so run them, append both the assistant response and the tool results to `messages`, and make another API call. Here `response` starts as the first `client.messages.create` result, and `run_tool` is your own function that executes a tool by name:

```python
while response.stop_reason == "tool_use":
    tool_results = []
    for block in response.content:
        if block.type == "tool_use":
            result = run_tool(block.name, block.input)
            tool_results.append({
                "type": "tool_result",
                "tool_use_id": block.id,
                "content": json.dumps(result),
            })

    messages.append({"role": "assistant", "content": response.content})
    messages.append({"role": "user", "content": tool_results})

    response = client.messages.create(
        model="claude-opus-5-6",
        max_tokens=1024,
        tools=tools,
        messages=messages,
    )
```

Once `stop_reason` has any other value, the loop exits and you read the text from the last response.